To debug a golf-course tee-time bot, a Go engineer marshals every Claude API request and searches the resulting string to learn whether a field was filled in or deliberately blanked. The string matching keeps breaking.

The Anthropic Go SDK's `param` package can inspect the struct directly. `param.IsOmitted(any)` confirms the presence of any field tagged `omitzero`. That includes the `Of`-prefixed variant fields of a request union, where only one can be non-zero. `param.IsNull` returns true for a field set to JSON `null` with `param.Null[T]()` or `param.NullStruct[T]()`.

With an example request struct `p` that has an optional string `Name` and a struct field `Point`:

```go
p.Name = param.Null[string]()
p.Point = param.NullStruct[Point]()

param.IsNull(p.Name)  // true
param.IsNull(p.Point) // true
```

The package is imported from `github.com/anthropics/anthropic-sdk-go/v2/packages/param`.